`'runRenderingContext'`, when it appears in the `supportedApis` list from `zoomSdk.getSupportedJsApis()`, signals that the Layers API is available to a Zoom App. This reading comes from the running-contexts guide in the zoom-apps-sdk skill of the partner-built Zoom plugin for Claude. The guide's Zoom Apps SDK example calls `showLayersButton()` only if the list includes that name:

```javascript
const { supportedApis } = await zoomSdk.getSupportedJsApis();

if (supportedApis.includes('runRenderingContext')) {
  // Layers API is available
  showLayersButton();
}
```